A freight brokerage runs self-hosted Claude Managed Agents to handle carrier bookings. Every Friday, an engineer opens a handful of agent sessions and skims them for anything worrying. She wants the review automated, and her manager wants to know whether automation adds a cost.

Risk detection is the feature of self-hosted Managed Agents that fits. It runs checks, and a check reviews agent sessions. It does add a cost: each review calls a model, Claude Haiku 5.5, through the inference provider that the self-hosted server uses, and that provider bills the brokerage for the calls.

Her budget request should therefore include model usage for the reviews. The first check covers sessions from the last 28 days, and daily checks follow. After a check completes, an administrator can read its cost on the **Risk detection** page.